An archivist wants to feed a long run of historical council minutes, roughly 600,000 tokens, to Claude Opus 4.8 in a single request. Her university has accounts with several cloud providers, and she needs to know which ones can take that much text at once.

The limit that matters is the context window, the amount of text the model can work with in one request. For Claude Opus 4.8 it depends on the platform. The window is 1M tokens by default on the Claude API, Amazon Bedrock, and Google Cloud. On Microsoft Foundry it is 200K tokens.

Her 600,000 tokens fit on any of the first three platforms. They exceed the Microsoft Foundry window, so there she would have to split the minutes into smaller portions.